**Q: So I'm filling in the struct for `joinSession` in the Zoom Video SDK on Linux, and I figured I always need a session name and a password, and the token is just an extra. Have I got that right?**

A: It is the other way round for those last two. In `ZoomVideoSDKSessionContext`, the struct that `IZoomVideoSDK::joinSession` takes in the C++ Zoom Video SDK for Linux, three fields are required: `sessionName`, `userName` and `token`, which is a JWT token. The `sessionPassword` field is the optional one.

```cpp
const zchar_t* sessionName;          // Required
const zchar_t* sessionPassword;      // Optional
const zchar_t* userName;             // Required
const zchar_t* token;                // Required: JWT token
```

All four fields have the type `const zchar_t*`.